Import, on the Import and export page in Claude Desktop Settings, loads a zip export onto a new computer for Claude for Government users whose organization allows the move. Select Import, then Choose file. Pick the zip file, select Continue, and select Import. Claude Desktop asks whether the file is your own export, and if you made it yourself, you select Import as my own. When the import finishes, the dialog reports what came over. Chats appear in the sidebar, and projects appear under Projects.